Dolores, a school bus driver, has had a sore knee for two weeks. She wants to see a doctor her insurance covers, and she would like to sort it out in the same place where she already asks Claude everyday questions. The Claude marketplace lists a plugin for this purpose, called Zocdoc. Its listing sums up what it does in three parts: "Find in-network doctors, see ratings from real patients, and book instantly." An in-network doctor is one who participates in the patient's insurance plan. For Dolores, that means the search for a covered doctor, the look at what other patients thought, and the booking itself all happen from within Claude. To start, she opens the Zocdoc page in the Claude marketplace and selects "Add to Claude," which opens in a new tab.